**Connector behind an MCP tunnel shows no tools**

*Claude Enterprise. Added a connector through our MCP tunnel, zero tools. Where do I start?*

Trace the connector's request along its path and find where it stops. The same checklist applies when adding the connector fails outright. Work through it in this order:

1. Confirm that the tunnel stack is connected, by checking the tunnel client's connection.
2. Confirm that the connector's organization lists this tunnel under **Tunnels**.
3. Confirm that the tunnel has a certificate.
4. Confirm that the subdomain in the connector URL matches a route in each install.
5. Confirm that the connector URL includes your MCP server's path, for example `/mcp`.